**Moments when spending is compared with the limit**

Just before a model request, and again whenever one of the agent's scripts makes a call, the server looks at the session's cost limit. Those are the two checks in a Claude Managed Agents (beta) session that has async tools turned on, meaning that the agent issues tool calls from scripts and doesn't go quiet while they run. The limit being checked is the session budget. It doesn't act as a strict ceiling, since work already underway may carry on after the cap and push list cost higher.